Denying an entire tool or naming a server under `permissions.deny` in Claude Code's managed settings also takes the matching tools out of the pool offered to the model and its agents. A hook cannot get around this by adding a name that reads as the denied one, because that name is removed too. The only case where this does not apply is `allowModsToOverrideDenyRules`. The removal is done by the sec-default mod in its `tool.list` hook.